Sales reps at a software reseller send contract questions to their commercial counsel through the company's team messaging app all day. She would like to know whether that app is covered by the plugin she is evaluating.

The answer sits in the chat category of the Legal Productivity Plugin, part of Anthropic's knowledge-work-plugins repository. The plugin's files write `~~chat` as a placeholder for whichever chat tool the user connects. The MCP server included for that category is Slack, and Microsoft Teams is listed as another option. If her company uses Slack, it matches the included server. If it uses Microsoft Teams, she connects an MCP server for that instead. Either route is open because the plugin describes its workflows by category, and any MCP server in the chat category works.